Streamable HTTP is the transport that an MCP server must use with workload authorization grants, the beta feature through which a self-hosted Claude Managed Agents server gets an OAuth access token for each agent. The MCP server's URL must be `https` and have no query or `%`, as in `https://mcp.example.com/tickets`. You also need an authorization server that fits, or the open-source server Keycloak with extra setup.